Three lines of standard Rust handle live display in the streaming example for the Claude API Rust SDK. One is an import at the top of the file, and the other two run for every text delta (each piece of text that the stream delivers): the first writes the piece and the second flushes standard output so that it shows on arrival. In order, they are `use std::io::Write;`, `print!("{text}")` and `std::io::stdout().flush()?`.

```rust
use std::io::Write;

if let Some(text) = event.text_delta() {
    print!("{text}");
    std::io::stdout().flush()?;
}
```